Priya runs a support bot over her company's help articles. Every Friday she reads a few dozen of its replies to judge whether they seem right, which is slow and subjective.

Anthropic's Claude Cookbook guide to retrieval augmented generation (RAG), published July 2, 2024, shows a measurable alternative: an LLM judge. A second model compares each generated answer with a reference "correct answer" and rules on whether they match, and those rulings yield end-to-end accuracy. The recorded run used Claude 3.5 Sonnet as judge. Each verdict came back as XML in this shape:

```xml
<content>
<explanation>The Generated Answer is correct. ...</explanation>
<is_correct>true</is_correct>
</content>
```

The `<is_correct>` value is `true` or `false`, so Priya can count it to get a score. The `<explanation>` tells her why an answer passed or failed. She needs a reference answer for every test question.